Consider a Claude Platform team choosing between a long-used workspace and an empty one for its AWS KMS key. The empty one is the better choice, provided it retains data, because older content is left under Anthropic's key. Had the team been on Claude Enterprise, its preparation would instead be reviewing which features get turned off or changed. Both checks come before setting up customer-managed encryption keys (CMEK).